# Choosing a backup signal for each storage event blind spot

`external_storage.failed` and `external_storage.recovered` are organization webhook events (beta, Claude API) that report the outcome of Anthropic's daily check on customer-owned storage buckets. They can go missing, so they shouldn't be your only signal. Watch for objects arriving in the bucket while you send requests, and catch up on missed events at a regular interval. Which backup matters depends on whether the bucket's `status.healthy` field reflects the problem.

**The status field helps in these cases:**

- The bucket was already failing when you added the events to an endpoint. You might miss `external_storage.failed`, but `status.healthy` is `false`.
- Buckets at several organizations, yours among them, start failing on one day. Both events and the emails might be missing, and `status.healthy` is usually `false`.
- Your default workspace's encryption key fails while it encrypts your endpoint's name, description, or signing secret. All events might be missed until the key works again, yet `status.healthy` is up to date.

**The status field can mislead in these cases:**

- Writes stop and restart between two checks. Both events might be missed and the field is unchanged, which leaves watching for objects as the signal.
- Only the IAM roles for Transcripts and Safety Cases fail. The daily check can pass anyway, so both events might be missed and the field might not change. Watch for those specific objects.
- The check reaches no result. Both events might be missed until one does, and the field is unchanged. The clue is that `status.last_checked_at` stops advancing. Review the IAM roles that grant Anthropic access, because a removed or changed role can be the cause.

These gaps also affect ordering. Your handler might see `external_storage.failed` twice in a row, or `external_storage.recovered` with no failure event ahead of it.